**Which metric do I use to score Claude's legal summaries? I assumed there'd be one number, and I planned to pick it after the build.**

Don't count on a single number. Judging summary quality is notoriously hard because, unlike many other natural language processing tasks, it often has no clear-cut, objective metric. The process can be highly subjective, since different readers care about different aspects of the same summary.

The timing should change too. Establishing success criteria, meaning the qualities you will judge summaries against, belongs among the steps you take before building legal summarization with Claude. The other two preparatory steps are deciding whether Claude fits the job and determining which details to extract.